A workflow is a predefined series of calls to Claude, and in applications built with the Claude API it executes more predictably and reliably than an agent, the design in which Claude plans its own use of basic tools. Workflows are also the better fit of the two approaches for solving problems that are specific and well defined.